Before averaging anything in a table of gym visits, a fitness chain's operations lead needs to know whether each line is one member, one visit or one day. The `/explore-data` skill in the data plugin of anthropics/knowledge-work-plugins says to understand a table's structure before analyzing it, and it asks five table-level questions. How many rows and columns are there? What is the grain, meaning one row per what? What is the primary key, and is it unique? When was the data last updated? How far back does the data go? The grain question answers her immediate worry. The last two questions tell her whether the table is current and whether its history reaches back to the months she wants to compare.